**I'd like to see the Claude PR review crew work before pointing it at my own code. Is there a sample, and how long does it take and what does it cost?**

There is a demo. From the `pr-review-crew` folder of claude-quickstarts, run:

```bash
python demo.py
```

It builds a copy of a small sample shop, `tinyshop/`, along with a pull request that adds a button to quote postage. That change has a bug that none of its own tests catch. The script runs the pull request review crew on it and prints the comment the crew would post.

In the authors' test setup, the demo took about 14 minutes and cost $0.68, plus $0.40 for Claude Code's own classifier, which checks commands in auto mode.